**I'm waiting for `incomplete_content` in my stream and it never fills**

*Switched a job from non-streaming to streaming with Resumable Messages enabled on the Claude API. Which event am I missing?*

You aren't missing one. A stream doesn't fill `incomplete_content`, the list that shows a paused response's unfinished block. The stream signals the same thing on the block's closing event:

```sse
event: content_block_stop
data: {"type": "content_block_stop", "index": 1, "incomplete": true}
```

If you parse events yourself, watch for `"incomplete": true` and leave that block out of the `content` you assemble. If you use the SDK's streaming helpers, they handle the sorting: an incomplete block is moved from `content` to `incomplete_content`. Resumable Messages is in beta, and `incomplete_content` is informational only, so you can resume without it.